To create a candidate through an AI assistant, a recruiter has two tools available: `create_candidate` and `create_talent_pool_candidate`. Acting on a candidate involves others, with `move_candidate` for moving one, `disqualify_candidate` for disqualifying one, and `add_comment` and `add_review` for adding comments and reviews. All six are listed on the Claude marketplace among the tools of the Workable MCP server, which connects an AI assistant directly to Workable for hiring and HR tasks.